A QA lead wants an automated process, whether an AI agent or the team's build pipeline, to check how interface components behave while the app is actually running. He asks what each component would have to expose for that to work.

Phase 3 of Anthropic's How We Claude Code workshop (anthropics/cwc-workshops, `phase-3-verify/`) shows one answer in a Vite + React todo app, under the name verifiable component architecture. Every unit declares three things: fixtures, invariants, and a machine-readable DOM contract. The DOM is the browser's representation of the page, and because the contract is machine-readable, an agent or CI (continuous integration) can observe it at runtime. For an in-depth tour of how the verification system works, he can open `phase-3-verify/docs/verification.html`. The code is a workshop sample and is not maintained.